Coinversa Pulse, a Claude marketplace plugin that draws its data from Hyperliquid, lets a user ask Claude to profile any wallet there. The listing's suggested prompt reads "Profile any wallet: PnL, win rate, biggest wins and losses, drawdown." PnL stands for profit and loss. The plugin's tools are read-only, and its listing says Coinversa never asks for wallet keys.